**Q: What's Panorama aiming for next with AI in schools?**

Panorama, the K-12 education company that uses Claude in Amazon Bedrock, is working on examples that districts can pass to one another. John Kennedy, formerly founder and CEO of Mesa (acquired by Panorama in 2023), said in Anthropic's case study: “We’re creating implementation models based on real educational data that districts can share, establishing clear pathways for responsible AI adoption.” The company's stated aim is to “increase capacity in K-12 education when it’s most needed—reducing teacher burnout while enabling personalized learning experiences,” and it intends to do so by developing education-specific AI implementations.